A bookkeeping assistant on the Claude API needs to shrink its long reconciliation sessions. The developer plans to send old turns to a different, cheaper model under a bare "summarize this" system prompt.

On-demand compaction (beta `compact-2026-09-04`), in which the server summarizes earlier messages into a signed `compaction` block, expects a different request. The compaction request is built from a request the app already sent. It carries exactly that request's `messages`, goes to the model the conversation runs on, and uses the conversation's own `system`, `tools` and `thinking` settings. The developer adds the field `"compaction": {"type": "summarize"}`, sets a `max_tokens` large enough to hold a summary, and sends the beta header.

For the bookkeeping app, the practical step is to save an earlier request's message list and reuse it unchanged, with the same model, system prompt, tool list and thinking configuration.